**Q: Can I get a consistent look by naming a style, like fantasy game UI? What would that prompt look like?**

Yes. Anthropic's November 12, 2025 article "Improving frontend design through Skills" says Claude has a rich understanding of popular themes, so a well-known aesthetic is a way to communicate the look you want. Its example asks for an RPG style and spells out palette, borders, textures, lighting and type:

```
<always_use_rpg_theme>
Always design with RPG aesthetic:
- Fantasy-inspired color palettes with rich, dramatic tones
- Ornate borders and decorative frame elements
- Parchment textures, leather-bound styling, and weathered materials
- Epic, adventurous atmosphere with dramatic lighting
- Medieval-inspired serif typography with embellished headers
</always_use_rpg_theme>
```

Anthropic reports that this prompt produced an RPG-themed UI.